# File Creation in Claude: An Overview

File creation is the Claude feature that produces and edits working files directly. Claude can build or change spreadsheets, documents, presentations and PDFs, then return them for further edits. The feature removes manual busywork such as formatting a document or assembling a deck, which often leaves little time for spotting opportunities or shaping the narrative. Team and Enterprise plans have additional information about code execution and file creation security, found under "Configuring network access".

## Where the time savings come from

Five kinds of work account for the hours that file creation saves:

1. **Combining data across sources.** Claude pulls together information from different PDFs, websites and spreadsheets so that nobody has to merge it by hand.
2. **Transforming content between formats.** A text document can become slides, and a PDF can become a spreadsheet.
3. **Handling repetitive calculations or formulas.** The same financial model structure or analysis framework doesn't need to be rebuilt from scratch each time.
4. **Creating multiple related documents.** A report, a presentation and a spreadsheet can tell one story with consistent data.
5. **Standardizing inconsistent information.** Claude cleans data in mixed formats, merges duplicate entries and normalizes naming conventions.

## Specialized outputs

Two narrower capabilities extend the feature beyond everyday office files. The first is PDF form filling: when a person supplies their information and context on how to answer, Claude completes the form. The second is LaTeX generation. For a mathematical proof or a piece of technical documentation, Claude can produce a LaTeX file with proper formatting and equations.